**Getting paused work moving again after `budget_reached`**

When a Claude Managed Agents session goes idle with the stop reason `budget_reached`, its cost at public list rates has hit the cap set at creation. Restarting it takes a single step in the Managed Agents beta: set a different cap or drop the cap, using a session update. No follow-up message is needed for the work the cap had halted, because acceptance of the update resumes it. For workflow runs, the sign of resumption is a `workflow_run.status_running` event, delivered for every run that the budget had paused.